Deciding whether to drop a `claude_artifact_version_...` or `claude_gen_file_...` ID after a 404 from Anthropic's Compliance API depends on the state of its source chat. A deleted chat, shown by a value in `deleted_at` or by a `claude_chat_deleted` activity naming it, means the content no longer exists and the ID can leave the queue. With a live chat, search the `artifacts` and `generated_files` arrays on its messages; a file no longer listed may have been deleted individually. The chat lookup behind these checks is Get chat messages.